Research, web search, and extended thinking are three Claude tools for research and reasoning. Research is a deep research mode that searches the web and synthesizes its findings into comprehensive reports. Web search works in real time to supplement Claude's knowledge with current information. Extended thinking gives Claude step-by-step reasoning for complex problems.